**`/resume` over SSH in Claude Desktop: "Couldn't load sessions from the host." Retry or escalate?**

Retry first. In a Claude Desktop SSH remote session, `Couldn't load sessions from the host.` means that the connection is down or that the host gave no usable answer when the app asked for the list of saved sessions. Have the user select **Try again**. If the message returns, the administrator has two checks to make: look at the log, and, if your setup has a launcher, confirm that the launcher answers correctly and in time.